"Multiple Meetings and Multiple Instances" is the title of a reference page in the meeting-sdk skill of the Zoom plugin, a partner-built Claude plugin kept in the GitHub repository anthropics/knowledge-work-plugins. The page takes up a question that it describes as common on forums: "How do I attend two meeting rooms at the same time?" Its file is `partner-built/zoom-plugin/skills/meeting-sdk/references/multiple-meetings.md`.